The figure "200+ integrations" appears in the Claude Marketplace listing for a plugin that supplies Claude with cross-system finance data. Those integrations are said to cover enterprise resource planning (ERP), customer relationship management (CRM) and human resources information systems (HRIS), along with spreadsheets, data warehouses and more. The plugin is Aleph, and by the listing's own account it offers this data in clean, structured form as a "governed source of truth."